Amara is planning a large migration of her logistics company's backend. Turning up the reasoning setting isn't quite what she's after; she wants Claude to orchestrate the substantial work itself.

Ultracode in Claude Code fits this. With ultracode on, Claude orchestrates dynamic workflows for substantive tasks. Although its toggle appears in the `/effort` slider, ultracode is a Claude Code setting and not a model effort level. It works at whichever effort level the session runs at; levels other than `xhigh` require Claude Code v2.1.284 or later. Amara can run `/effort ultracode` to turn it on for the current session.

Ultracode is unavailable in two cases: when workflows are turned off, and when the model doesn't support `xhigh` effort. Opus 4.6 and Sonnet 4.6 lack `xhigh`, so she can't use it with either.